**Interview question with a model answer: caching a long Claude conversation**

*Question.* A coding helper built on the Claude Messages API sends its growing history with every request. Using explicit prompt caching, how would you avoid processing that history repeatedly?

*Model answer.* I would cache the conversation incrementally. A cache breakpoint is a block marked with `"cache_control": {"type": "ephemeral"}`, and I would use two. The first goes on the system message and never moves. The second goes on the final block of the final message and shifts to the newest message each turn. Every request then reads the conversation up to the previous turn and writes only the new assistant and user turns, so context is maintained without reprocessing it.

*Follow-up: once the marker leaves last turn's block, is that cache entry wasted?* It is not. The system looks up the longest previously cached sequence of blocks without being told where it ends. Provided the request comes within 5 minutes, the formerly marked blocks are read from the cache and their lifetime is refreshed.

*Follow-up: why spend a marker on the system message?* Users pause. After more than 5 minutes without use the system message can be evicted, and its marker makes the next request add it to the cache again.

*Follow-up: suppose the helper grows to four breakpoints, for tools, instructions, RAG (retrieved) documents and conversation history. What does one more turn invalidate?* Nothing, as long as the turn is appended and earlier content is unchanged. All four cached segments are reused in that case.